**Source code, issues and package docs for Go**

*Just starting with Claude in Go. I'd like to read the SDK's implementation, browse its types, and maybe suggest a feature. Are issues only for bugs, and where does everything live?*

The Anthropic Go SDK's source code is on GitHub at `github.com/anthropics/anthropic-sdk-go`. Its issue tracker, `https://github.com/anthropics/anthropic-sdk-go/issues`, isn't limited to bugs: questions and suggestions are welcome there too, so your feature idea fits.

To browse types and functions, open the Go package documentation at `pkg.go.dev/github.com/anthropics/anthropic-sdk-go/v2`. Notice the `/v2` suffix on that address, which matches the module path of major version 2; the repository address has no such suffix. The full list of request options is one level down, at `pkg.go.dev/github.com/anthropics/anthropic-sdk-go/v2/option`.